The Plugins API endpoint `GET /v1/organizations/plugins/{plugin_id}/installation_settings`, named List Plugin Installation Settings, works for organization-owned Plugins. Called with the ID of a member-owned Plugin, it returns 404. The reason is that a member-owned Plugin has shares instead of installation settings, the records that say which members an organization-owned Plugin is for. The Plugins API itself is limited to Claude Enterprise organizations.